Two colleagues at a retail chain compare drafts from the same tool and notice different banners at the top. The staff attorney's draft carries one line and the HR lead's carries another, and the HR lead asks whether something is broken.

Nothing is. In the ai-governance-legal plugin from Anthropic's claude-for-legal repository, the work-product header on every output depends on the role chosen during the cold-start interview, the plugin's setup conversation. A lawyer gets:

```
PRIVILEGED & CONFIDENTIAL — ATTORNEY WORK PRODUCT
```

A non-lawyer gets:

```
RESEARCH NOTES — NOT LEGAL ADVICE
```

The non-lawyer's outputs are also framed as research for attorney review. The role comes from the question "Who'll be using this plugin day to day?", which offers one lawyer or legal professional option and two non-lawyer options, with or without regular attorney access.